**Q: I'm doing a master's in history. My understanding is that Anthropic's campus track for grad students takes humanities people as well as STEM people. Correct?**

Correct. Claude Campus Conversations, the grad student track of Anthropic's Claude campus program, is for STEM or humanities master's students who are passionate about ensuring AI has a positive impact on education and society. Its leaders host discussion groups and events with fellow students on the big questions in AI and society. They help students build AI fluency by creating spaces where people showcase and discuss what they have built with Claude. They also visit the Anthropic office and connect with the global ambassador community. During the initial pilot period, this track may select from a smaller pool of schools.